M&A due diligence, legal discovery and support over product docs have two things in common: the documents change slowly and agents query them again and again. Any corpus with both traits suits a build-once, ask-many-times wiki, according to the README of the knowledge-wiki quickstart in the anthropics/claude-quickstarts repository. Of those three uses, due diligence on a deal is the one the Claude Managed Agents tutorial works through as its example.